**Q: As an editor, I need to separate words we discourage from words we ban outright. I've heard the Brand Voice plugin's guidelines make that distinction. Do they?**

They do. The Terminology Guide in the guideline template of Tribe AI's Brand Voice plugin for Claude Cowork sorts terms into four tiers, each in its own table:

- **Must-Use Terms**: the term, when and how to use it, what it replaces (the "Instead Of" column) and an example sentence.
- **Preferred Terms**: the term, usage guidance and an example sentence.
- **Avoid These Terms**: the term, why to avoid it and an alternative.
- **Never-Use Terms**: the term and the reason it is prohibited.

Discouraged words belong under Avoid, which supplies a substitute. Banned words belong under Never-Use, whose table has no alternative column.